Delivery Hero's team was investing in agent-driven operations and safer rollouts while also expanding what Herogen, its autonomous software delivery agent, can build. The Claude customer story on the company ties this to a view held by Vice President of Platform Rodrigue Schäfer: when agentic engineering speeds up development, the constraint shifts downstream, because more changes reaching production bring more incidents if the change failure rate does not improve.